**Switching to `allowedEgressHosts` or another newer key name**

`allowedEgressHosts` and `workspaceVmDiskSizeGB` are two of six newer key names in the managed configuration of Claude Desktop on 3P (third-party deployments). Before changing a configuration to use any of them, update every device to Claude Desktop 19.28495.0 or later. A device on an earlier version leaves the setting unset when it receives the newer name, and it can turn off other settings too. Until the update is complete, keep the earlier names, such as `coworkEgressAllowedHosts` and `coworkVmDiskSizeGB`.